Reading an agent's output, a purchasing clerk sees a paragraph saying a sale might triple demand, yet the quantity at the bottom matches an ordinary month. The `forecasting` skill in StockPilot, the Code with Claude 2026 workshop W5, names this exact pattern as the failure mode to avoid in promo forecasts. It happens when the lift is stated in prose, such as "could be ~3×", while the returned `forecast_qty` is still the un-lifted baseline mean. `forecast_qty` is the number that the skill passes on to the reorder-policy skill, together with `confidence` and `flags`. The skill's instruction is: "Anchor the *number*, not just the narrative." A lift that appears only in the explanation leaves the quantity unchanged.